Old test results for a meeting summarizer came from Claude Sonnet 3.7, and an engineer revisiting them would like Anthropic's published performance and safety details for that model beside the numbers. Working from the address used for Claude Sonnet 4.5, he types the family name first and the version second.

The listed address uses the opposite order. The Claude Sonnet 3.7 System Card is at https://www.anthropic.com/claude-3-7-sonnet-system-card, where `3-7` precedes `sonnet`. By contrast, the Claude Sonnet 4.5 card is at https://www.anthropic.com/claude-sonnet-4-5-system-card, with the version after the name. System cards are Anthropic's documentation of Claude models, and the one for Claude Sonnet 3.7 includes performance and safety details, which is what the engineer is after. The Model cards page at https://platform.claude.com/docs/en/resources/overview links to it directly.